The certificate copy to added hosts is part of switching a multi-host Docker Compose install of a Claude Enterprise MCP tunnel to a certificate authority (CA) that setup added. An added host uses its first host's CA, so it needs the new server certificate from the first host. Copy the certificate to every added host during the step that serves the new certificate. For a research preview tunnel, the repair applies only on release 3.0.0 or later.